**Questions and answers: a Claude Managed Agents session at its budget cap**

A session budget is a ceiling on a Managed Agents session's list cost, its consumption priced at public list rates. These answers cover what a client can do once that ceiling is reached.

*Can I still return a tool result?*
Yes. Settle events, which resolve work already under way, remain accepted. There are four: `user.tool_confirmation`, `user.tool_result`, `user.custom_tool_result` and `user.interrupt`.

*Can I send a message telling the agent to continue?*
No. `user.message`, like anything that starts new work, gets a 400 that names the four accepted types. Events never resume the session. Changing or removing the budget is what restarts it.

*Why does my multiagent session report `requires_action` when one thread ran out of budget?*
A pending tool ask outranks the cap at the session level. With one thread at `budget_reached` and another at `requires_action`, the session shows `requires_action`. Respond to the ask normally, because settle events pass through.

*Does all spending end at the cap?*
Not always. In a session that uses async tools, scripts and calls left open at the cap can keep going, and the cost can climb further past it.

*How do I take the budget off, and how does my client see that?*
Update the session with `budget: null`. The resulting `session.updated` event carries `budget: null`, and there is no separate removal flag to look for.

*Can I remove the budget briefly and restore it afterwards?*
No. Removal is one-way for a session, and the budget can never be re-added. To let work continue under a limit, change the cap.